**Sample traffic for a practice audit**

Mei is a data analyst preparing to study how often each specialist in a multi-agent system gets called. Her own system has not launched yet, so she has no logs to practice on.

The support-desk example in Anthropic's single-agent-loop-kit repository includes such logs in `traces/traces.jsonl`. The file contains 200 production traces, and they are synthetic, like the made-up company Tamberwick Home that the example portrays. The format is one line per subagent call. A subagent is one of the six specialists behind the example's router, each with its own prompt, tools and context. Because each line of `traces/traces.jsonl` corresponds to a single call, Mei should count lines as subagent calls when she works through the file. She should also treat anything she finds as describing synthetic data.